**Q: New to Kubernetes here. Our Claude Enterprise MCP tunnel runs on Helm, and we made the token's Secret by hand. Do I edit that Secret with the replacement token?**

Create a new Secret instead. When you manage the Secret yourself, the new connect token goes into a fresh one, under the key `connect-token`:

```bash
(
  printf 'Connect token: '; read -rs TOKEN; echo
  [ -n "$TOKEN" ] && printf %s "$TOKEN" |
    kubectl -n mcp-tunnel create secret generic "tunnel-connect-$(date +%Y%m%d%H%M)" \
      --from-file=connect-token=/dev/stdin
)
```

The `read -rs TOKEN` part takes the token without echoing it, and the pipe passes it to `kubectl` on standard input. The Secret's name ends in a timestamp, and `kubectl` prints that name, which you need in order to point the install at it. Replace `mcp-tunnel` if your install uses another name.